**Q: I just updated Claude Code and `claude mcp add --web` still says `--web isn't available yet`. I take it my plan simply isn't supported?**

Not necessarily, since the check for your plan may not have finished. First confirm the requirements: a claude.ai login, plus Claude Code v2.1.330 or later on Pro, Max, or Ultra, or v2.1.332 or later on Team or Enterprise. Then try again.

If the message persists, add the MCP server to your Claude Code configuration with `--transport http`. Team and Enterprise users have a second route: look for the connector at claude.ai/customize/connectors, connect it if it's there, and run `/reload-plugins` or start a new session. If it's missing, ask an Owner to add it in **Organization settings > Connectors**, then rerun the command.